While testing a Rust integration that a colleague handed over, Wen notices that it introduces itself with a library's name and version number rather than the project's own.

The integration is a Model Context Protocol (MCP) server built on the Rust `rmcp` crate, and the cause is a missing assignment. Such a server describes itself in the `ServerConfig` returned by `get_info`, a method of the `ServerHandler` trait. Without `server_info` set, the server reports the `rmcp` crate's own name and version. The MCP Rust weather server tutorial (revision 2026-07-28) sets it explicitly:

```rust
fn get_info(&self) -> ServerConfig {
    let mut info = ServerConfig::default();
    info.server_info = Implementation::new("weather", "1.0.0");
    info.capabilities = ServerCapabilities::builder().enable_tools().build();
    info
}
```

The first argument of `Implementation::new` is the server's name and the second is its version. Wen adds that line with her project's values and rebuilds the server.